Late in each billing month, a tabletop game-master bot seems to lose the thread of its own plotting. The transcripts are intact, but a spending guard in the code picks a cheaper Claude model for each turn once a threshold is crossed.

On the Claude API this appears as `model_binding_mismatch`. Under preserved thinking, each `thinking` block's `signature` records the model that produced it, and the model check asks whether the model now reading the block can read that producer's blocks. A downgrade, a cheaper-model route or a fallback can send the conversation to a model that cannot. An unreadable block is dropped, not rejected.

This result carries no `pattern` and no header, so looking for either finds nothing. The places to inspect are code that chooses a model ID per turn and any router or fallback logic, such as this spending guard.